A music supervisor is choosing a soundtrack for a sneaker commercial and wonders which songs and artists young people bring up most, particularly young women in Texas. The Cafeteria connector for Claude, which queries Cafeteria's research on young consumers (Gen Next), can find what is most mentioned for a topic. It returns ranked brands, products, people, shows and songs. The rankings come with two measures: a mention count and a unique-respondent count, so she can see both how often a name came up and how many different people named it. Results can be filtered by age, gender and US state, which matches her question. She needs a Cafeteria account, and the ranking depends on the data available to her organization and the filters she picks.